`% (n/N)` is how the hillclimb `report.html`, the eval report in the Claude API skill, displays an aggregate percentage together with its counts. The figure is not read from a stored total. Each aggregate in the UI is computed at render time from `examples[].results`, the field where every eval example keeps its results for each variant. Because of this, the displayed percentage always agrees with the rows listed, and it keeps agreeing when a split filter or a tag filter narrows the list.